**Code review: a keep-tail compaction step in Python**

The change below is meant to implement keep-tail compaction, the beta Claude API pattern that summarizes a conversation's older turns and resends the recent ones verbatim. It uses the Anthropic Python SDK and Claude Opus 5.6. Here `client` is an `anthropic.Anthropic()` instance, `history` is the message list, `SYSTEM` is the system prompt and `KEEP_TURNS` is the number of turns to retain.

```python
split = -2 * KEEP_TURNS
recent = history[split:]
summary = client.beta.messages.create(
    model="claude-opus-5-6",
    max_tokens=16000,
    system=SYSTEM,
    messages=history,
    compaction={"type": "summarize"},
)
history = [{"role": "assistant", "content": summary.content}, *recent]
```

**Comment 1: wrong messages sent.** Passing `history` puts the recent turns into the summary too, because the API summarizes all the messages a compaction request contains. Send only the slice before the cut.

**Comment 2: missing beta.** Add `betas=["compact-2026-09-04"]`. The request that follows, carrying the compaction block and the kept turns, needs the same beta, so check that call site as well.

**Comment 3: unconditional swap.** Overwrite `history` only after confirming that `stop_reason` equals `"compaction"`.

**Comment 4: keep this part.** Taking `recent` as a plain slice is correct. Kept turns must go back exactly as they sit in the history, with any thinking blocks still in them, so no code should trim or rebuild them.

Revised version:

```python
split = -2 * KEEP_TURNS
older, recent = history[:split], history[split:]
summary = client.beta.messages.create(
    model="claude-opus-5-6",
    max_tokens=16000,
    system=SYSTEM,
    betas=["compact-2026-09-04"],
    messages=older,
    compaction={"type": "summarize"},
)
if summary.stop_reason == "compaction":
    history = [{"role": "assistant", "content": summary.content}, *recent]
```

The new history is the returned summary as an `assistant` message followed by the untouched recent turns.